# Worked example: verifying a host key on a first SSH connection in Claude Desktop

Priya manages a Linux build machine and wants Claude Desktop to run Claude Code on it over SSH. She enters `dev@build.example.com` in the Add SSH connection dialog and selects **Test connection**.

Desktop asks `Connect to SSH host?`. The machine is hers and she trusts it, so she selects **Connect**. Trust matters here: a person who has taken over a remote machine can act as her in Claude, even after she disconnects, and can use some of Claude's tools on her own computer while she is connected.

Next comes `Connect to <host> for the first time?` with a fingerprint. A host key proves which machine is on the other end, so she has to compare the displayed fingerprint with the machine's own. She reads the machine name in the dialog first, because it could be a jump host (a machine the connection passes through) and not the final target. It names the build machine.

At that machine's console she runs:

```
ssh-keygen -lf /etc/ssh/ssh_host_ed25519_key.pub
```

A connection she already trusts would have served as well as the console. The command applies to Linux and macOS, and had the dialog shown an ECDSA or RSA key, she would have swapped `ed25519` for `ecdsa` or `rsa`. For a machine run by someone else, she would ask that person for the fingerprint.

The two fingerprints match, so she selects **Trust and connect** and enters her key passphrase at the login prompt, which can also ask for a password or one-time code. A mismatch, or no way to check, would have meant not connecting, since something may be intercepting the connection.